**Q: I assumed the recon gaps from TRES would show up as a little widget inside the chat, at least when there are only a few. Is that how it works?**

No. The tres-recon-gaps skill, part of the TRES Finance plugin for Claude Code, tells Claude always to generate a standalone `.html` dashboard file as the primary output and not to fall back to an inline widget. It makes no exception for small result sets.

To build the file, Claude is directed to read `references/html-template-notes.md`, which holds the full visual spec: fonts, colors, layout, column widths, modal behavior and API call mechanism. After the file is generated, the skill has Claude hand it to you with `present_files`.